A firm administrator is asked by a managing partner what Claude would be able to see if associates connected it to the firm's practice system, and whether a junior lawyer could reach matters they are not assigned to. Clio's plugin listing in the Claude marketplace answers this directly. It says that matters and firm data stay securely governed in Clio, and that Claude reaches only what the user's Clio permissions allow. Access through Claude therefore follows each person's own Clio permissions: a junior lawyer reaches through the plugin only what those permissions already allow. The administrator reviews the permissions set in Clio, since those decide what each user's Claude can reach. The plugin also requires Clio Work.